**My understanding is that the "not legal advice" line goes on the plan summary but stays out of the YAML file in the claude-for-legal study-plan skill. Correct?**

Correct. The skill requires this verbatim header, taken from the plugin config's `## Outputs` section:

```
STUDY NOTES — NOT LEGAL ADVICE
```

It must be the first line of every in-chat plan summary and of any human-readable companion file saved next to the YAML, such as `study-plan.md`. The skill describes the header as the output's identity rather than a disclaimer afterthought, and it says not to omit, rephrase or relocate it. The header doesn't go inside `study-plan.yaml`, because that is a data file.